A backend developer starts a task at claude.ai from a tablet and finds that a plugin which worked at his desk does nothing. The plugin includes a local MCP server, one that runs on his own machine, and that machine's Claude app is closed.

Desktop is the full Claude Cowork experience. Four capabilities reach things on the computer: local file access, local connectors (including plugins with local MCP servers), browser use, and computer use. From web and mobile, they work only through the Claude Desktop app, which must be open on the machine even when the session runs in the cloud on Anthropic's servers. His fix is to leave Claude Desktop open on the workstation. Computer use has its own plan conditions: it is available on Pro, Max, and Ultra, and is in beta with a gradual rollout on Team and Enterprise.